**Async tools are not async functions**

The Messages API feature named async tools lets Claude go on working while a slow tool runs. It has no connection to async functions in application code. A Python SDK tool declared with `async def` and the `@beta_async_tool` decorator for the async client is simply an async function; it does not use the async tools feature. Under the SDK tool runner, the beta helper that automates the tool-use loop, Claude waits for the result of every tool.